**When the write-up is done and someone must choose what happens next**

An in-house lawyer reaches the bottom of a draft privacy review for a location sharing feature and wonders who decides the next move: her or the tool that drafted it. She ran this command from the privacy-legal plugin in Anthropic's claude-for-legal repository:

```
/privacy-legal:pia-generation "Location sharing feature"
```

The pia-generation skill drafts a Privacy Impact Assessment (PIA). It instructs Claude to end the output with a next-steps decision tree, a set of options for what to do next, following the `## Outputs` section of the plugin's CLAUDE.md configuration file. The skill divides the work in one line: "The tree is the output; the lawyer picks." She therefore reads the branches and chooses one herself. This matches the plugin's stated approach, in which a lawyer reviews, verifies and decides.